**Q: My Claude Agent SDK agent edited a file even though `Edit` isn't in my `allowed_tools`. Is that a bug? I thought the list blocked everything else.**

That can happen by design. `allowed_tools` in Python (`allowedTools` in TypeScript) only pre-approves the tools it names. The agent can still call other tools, subject to the permission mode, which sets how much human oversight applies. For example:

```python
options = ClaudeAgentOptions(
    allowed_tools=["Read", "Glob"],
    permission_mode="acceptEdits",
)
```

An agent with these options can edit files, because `acceptEdits` auto-approves file edits even though only `Read` and `Glob` are listed. To limit the agent's built-in tools to a specific set, pass that set as the `tools` option. For read-only analysis, that set is `Read`, `Glob` and `Grep`.